"Why not hand everyone a renewable login and end the complaints?" asks Owen, a product manager whose team connects several Model Context Protocol (MCP) clients to a ticketing system. He expected the protocol to make this automatic.

The authors of MCP SEP-2207 (OIDC-Flavored Refresh Token Guidance, created 2026-02-04, Final) weighed always issuing refresh tokens and rejected the approach. It ignores client capabilities, since some clients cannot store refresh tokens securely or cannot use them, and it ignores Authorization Server security policies.

Owen's developers have two signals instead. A client that intends to use refresh tokens and can store them securely SHOULD include `refresh_token` in its `grant_types` metadata. It MAY also request the `offline_access` scope when the Authorization Server lists it in `scopes_supported`. The client MUST NOT assume that either step guarantees a token. The SEP is a historical record, so the current MCP specification governs.